**Clearing the planning context when approving a Claude Code plan**

In Claude Code's plan mode, Claude reads files and runs exploratory shell commands before proposing a plan. If you want to approve that plan and clear the planning context in one step, the plan approval prompt can offer an option that does both, placed first in the list. The option appears only when a particular setting is enabled, and that setting is named `showClearContextOnPlanAccept`.